**Structure of a breakout**

A breakout in the Python Claude Agent SDK workshop (`anthropics/agent-sdk-workshop`) is an exercise in which attendees assemble an agent from pre-built parts, and every breakout has the same shape:

```text
config.py
run.py
README.md
data/
```

All of them also use the same runner from `_shared/`. As a result, a person who has learned one breakout can facilitate any of the others.